**Bank transfer payments for Claude API invoices**

Bank transfer payment of a Claude API invoice requires an amount that matches the invoice exactly. A transfer that falls short, even by a few cents, won't be applied to the invoice. The invoice remains past due until the remaining amount arrives, so the organization has to send the difference to complete the payment.